**A tutorial told me to tune randomness with `top_p` or `top_k`. Which values suit Claude Sonnet 5?**

None, because Claude Sonnet 5 rejects those parameters. A request to `claude-sonnet-5` that sets `top_p` or `top_k` returns a 400 error, and setting `temperature` returns a 400 error as well. Swapping one of the three for another therefore won't get the request through.

Leave all three fields out when the model is Claude Sonnet 5. If you copy sample code from that tutorial, delete any line that sets `temperature`, `top_p`, or `top_k`, and check shared configuration or helper functions that might add them without your noticing.